Thinking block-binding controls have two parts, `thinking.block_binding` and `input_transformations`, and one beta, `thinking-binding-controls-2026-08-01`. That beta enables them on the Claude API, Claude Platform on AWS, Amazon Bedrock and Google Cloud Vertex AI. Support on Microsoft Foundry has not been verified either way. Wherever the header is rejected, the approach to take is strip-and-retry.